Suppose a company has its own web editor or dashboard and wants it to appear inside Claude. If the company's developers already run a working MCP App in Claude from a remote MCP server, they can place that website in an `<iframe>` within the app's view, which is the name for a single rendered instance of the app's UI. A website loaded this way is called an embedded site.